A product manager at a small fintech company finds a demo online in which several AI agents research acquisition targets together, and she asks whether her team could ship it or cite its numbers. The demo is Deal Desk, found under `production-ready-agent` in Anthropic's GitHub repository anthropics/cwc-workshops. It puts a chat-first interface on top of a multi-agent M&A (mergers and acquisitions) research team built on the Claude Managed Agents API.

Its README sets clear limits. Deal Desk is workshop sample code, it is not maintained, and it is not accepting contributions. All of the companies and financials in it are fictitious, so none of its figures describe real businesses. Her team can study it as an example of building on the Claude Managed Agents API, but it should not expect upkeep or plan to send changes back.